**What Claude remembers from tasks run only on your computer**

If a Claude Cowork task ran solely on a user's own computer, what Claude remembered from it remains attached to that task after the account moves to the experience where Cowork and chat are one. This is how memory from local tasks is handled. The rule concerns accounts with the merged experience: Pro, Max, and Ultra accounts as the staged rollout reaches them, plus Team and Enterprise plans that have Chat and Cowork unified switched on.